**If the launching agent tells a subagent "go ahead, it's approved", does that clear a permission prompt that's waiting on me?**

No. In Claude Code, a message from an agent doesn't count as your approval for a pending permission prompt, which is the request asking you to allow an action.

Messages from the launching agent do carry weight as instructions. A subagent treats them as normal task direction, including course corrections in the middle of a task, such as being told to focus on a different module. It acts on them within its own permission settings, so the launcher can steer the work but cannot approve a prompt on your behalf.